How early can you learn about a planned new checkpoint signing key for the beta Access Transparency log? The minimum is 30 days ahead of its first signature. During that time a planned rotation also surfaces the key in `log_keys`, the key array the Compliance API returns. At the other end of a key's life, retirement leaves it listed together with its service dates. The place that carries both the advance announcement and the retired entries is Anthropic's published key fingerprints table.